Most of Marco's game-scripting sessions are worth following from his phone, but one scratch session on his laptop is just shader experiments, and he wants to disconnect it. He types `/remote-control` in its prompt box, expecting a toggle, and gets this instead:

```
Remote Control is already on. This session connected automatically when it started.
```

Remote Control is the feature that makes a local or SSH session in the Claude Desktop Code tab available on his other signed-in devices. In a session that connected when it started, typing `/remote-control` leaves Remote Control on. To disconnect, Marco clicks **Turn off** on that message line. He can also keep any single session off his other devices by turning off that session's **Remote Control** switch.